A finance graduate is preparing for interviews at a large fund company and wonders which AI products the people there actually touch, and whether analysts and programmers use the same ones.

At T. Rowe Price, the global investment management firm, the split was laid out when the firm and Anthropic announced their expanded work on September 10, 2026. As of that date, portfolio managers and analysts were working with Claude and Claude Cowork on fundamental research, the firm's own study of information that its investment decisions rest on. The firm's developers were using a different Anthropic product, Claude Code, to build investment tools. A candidate for an analyst seat would therefore be joining the group working with Claude and Claude Cowork, while a candidate for a developer role would be joining the group working with Claude Code.